**Design note: planning a multi-cloud research agent around interleaved thinking**

*Context.* The team is building a Claude agent that looks up records, and each lookup determines what it fetches next. That dependence is the case in which interleaved thinking matters. The term refers to thinking that takes place between tool calls, so Claude can examine a result and change course before calling again or answering.

*Platform choice.* The agent may be deployed through more than one provider. Interleaved thinking has stable availability on all of these:

- Claude API
- Amazon Bedrock, including bedrock-runtime
- Claude Platform on AWS
- Claude Models on Google Cloud (Anthropic managed)
- Claude Models on Google Cloud (Google managed)
- Microsoft Foundry

The first build uses `claude-opus-5-6`, a supported model. On each platform above, Claude Opus 4.5 and Claude Haiku 4.5 interleave only through the deprecated extended thinking plus the beta, so the design avoids them.

*Product choice.* With the Messages API, interleaving comes on by default through adaptive thinking. If the agent later moves to Managed Agents, it is always on there, and Managed Agents sets adaptive thinking itself.

*Limits and cost.* A typical task involves many tool calls, and Claude can think after each one. Output limits and cost estimates must therefore allow for reasoning throughout the loop, not just one round at the beginning.

*Data retention status.* For the record, the feature is eligible for zero data retention (ZDR), subject to restrictions on Covered Models.